# Worked example: one MCP extension from Experimental onward

This example follows a hypothetical extension through the Model Context Protocol lifecycle defined by SEP-3392 (created 2026-09-25). It starts in `experimental-ext-tool-annotations`, a repository that hosts several extensions. At Final, that repository was classified as Experimental and left unchanged, along with `experimental-ext-interceptors`, `experimental-ext-variants` and `experimental-ext-triggers-events`.

**Requesting Beta.** The extension needs an Extensions Track SEP, because from Beta onward the MCP project's name stands behind it. It moves to an `ext-<area>` repository, with its specification in `specification/beta/`. Its neighbors stay in the experimental repository.

**Iterating in Beta.** Implementers find a flaw. The fix needs Extension Maintainer approval only, even if it is breaking. Sending every change to the Core Maintainers would stall the extension behind a review process that takes months.

**Exit A: Stable.** A second Extensions Track SEP is filed. Stable promises that behavior is fixed within a protocol revision, so Core Maintainers first judge what Beta produced: real usage, independent implementations and conformance. Skipping Beta would have required a waiver from the Core Maintainers, since Beta is where such evidence is easiest to gather and a design is cheap to correct.

**Exit B: Core.** A Standards Track SEP places the feature in a core revision R, for example `2027-01-01`. A client that still supports earlier revisions continues to advertise the extension identifier. It cannot tell in advance whether a server supports R, because revisions are negotiated per request. A server that predates R answers with the extension's final revision, and a request declaring R or later gets core behavior whether or not the identifier is advertised.